A consultant inherits a client's Terraform code and has to find out whether anyone has begun deleting the client's storage bucket connection to Anthropic. He looks under the active status and finds only a health flag and a timestamp.

He is looking in the wrong block. The Anthropic Terraform provider (public beta) has a data source named `anthropic_beta_external_storage`, which describes a bucket in an organization's own cloud account that Anthropic writes inference data to. Its `status` has four nested blocks: `active`, `available`, `draining` and `pending_configuration`. Only `status.draining` has the read-only Boolean `removal_started`, and it carries that attribute in addition to `healthy` and `last_checked_at`. The `active` and `available` blocks have just those two attributes.

The path he needs is `status.draining.removal_started`, which is true once a delete has started removing the storage.